Amara runs operations and has a recurring headache: far more documents and records arrive than her team can read, so problems are noticed late. She assumes coding tools only help programmers and asks whether her work is different.

Several startups apply agents to this kind of routine. Anthropic's "The Claude Code guide for startups" (August 20, 2026) lists three examples of agents accelerating recurring, often tedious processes:

- Crosby summarizes thousands of legal documents with subagents.
- Commure sweeps claims data to flag anomalies across sites.
- Translucent continuously mines hospital financial data for warning signs no analyst team could catch in time.

The reason, according to the guide, is attention. Handing routine work to agents let these companies focus more on their competitive advantage, customer relationships and top-line growth. It describes creating such process agents, alongside using agentic loops in Claude Code for development, as a consistent pattern.